Under the asset-comps synthesis phase, part of the `anthropics/life-sciences` repository, every efficacy and safety figure in a competitive map is given with four pieces of context: its trial, population, line of therapy and comparator. The phase also fixes the meaning of two terms. A competitor described as "ahead of" or "behind" the subject asset, the drug the map is built around, is being placed by development timing, and the words say nothing about efficacy or safety.